**Q: What goes in the financials table on the S&P Global equity research tear sheet?**

A: The tear-sheet skill in the S&P Global plugin, a partner-built plugin in the anthropics/financial-services repository, generates a short company profile as a Word document. Its equity research template specifies a Financial Summary that is one dense table covering three years, in millions of dollars ($M), with columns headed by the actual fiscal year labels. The rows, in order, are:

| Metric ($M) |
|---|
| Revenue |
| Revenue Growth % |
| Gross Margin % |
| EBITDA |
| EBITDA Margin % |
| Net Income |
| EPS (Diluted) |
| Free Cash Flow |
| Net Debt |